**Every level passed, but were the tasks too simple?**

When all effort settings score alike in a Claude API test, look at what the sample contained before adopting the cheapest one. Simple requests show the least difference between levels, so they can conceal what more effort buys. Higher effort pays for itself on the most difficult tasks, known as the hard tail, and an effort sweep should include at least one known hard case to test it.